To save on calls, a developer at a car-wash franchise bundles a month of customer reviews from every location into one giant prompt for Claude Haiku 5.5. The bundles have grown from about 80K tokens to about 130K, and the cost has risen far faster than the review count.

Claude Haiku 5.5 is priced in two tiers, chosen by prompt size. MTok means one million tokens.

| Prompt size | Input / output per MTok |
|---|---|
| 100K tokens or fewer | $0.10 / $0.50 |
| Above 100K tokens | $0.50 / $2.50 |

The 130K bundles fit easily in the 1M context window, but they land in the upper tier, where both rates are five times higher. Since the reviews are independent of each other, splitting a bundle by region into prompts of 100K tokens or fewer brings each request back to the lower tier.